A developer has cloned Anthropic's anthropics/life-sciences repository on GitHub and wants to know what instructions govern the moment when a finished trial forecast is broken into statements for checking. The skill in question is Clinical Trial Forecast (folder `clinical-trial-forecast`), which estimates the probability that a registered clinical trial meets its goal. Its claim-extraction step follows a prompt kept in `reference/inline_prompts.md`, so that is the file to open.

Two features of the step are stated there. First, it reads the report from a file. Second, every extracted claim also receives a public restatement. The reason for the restatement is that the skill's claim checkers may use outside sources, so each claim needs a version written for them.